`budget_reached` is the stop reason on `session.status_idle` when a Claude Managed Agents (beta) session hits its budget. It illustrates a general rule about workflow runs, the executions of programs that an agent writes to run many agents: a run that is paused does not hold the session in `running`. The session can therefore be idle while the run remains open. Seeing this stop reason, or any idle during a pause, is not completion, because the work is unfinished until the run ends.